**Q: My CITE-seq antibody signal has a lot of background. How do I get cleaned-up protein values from a trained totalVI model?**

Call `get_normalized_expression` and take the second value it returns. Those are the denoised protein values, with background noise removed from the protein measurements. The totalVI reference in the scvi-tools skill of Anthropic's Bio-Research plugin discards the first value with `_` and stores the protein result in `adata.obsm["protein_denoised"]`:

```python
_, protein_denoised = model.get_normalized_expression(
    return_mean=True,
    transform_batch="batch1"  # Optional: normalize to specific batch
)

adata.obsm["protein_denoised"] = protein_denoised
```

The `transform_batch` argument is optional and normalizes to a specific batch, `"batch1"` in this example. Without it, the call is `_, protein_denoised = model.get_normalized_expression(return_mean=True)`.